Rafael is writing a footnote renderer for a study app built on Claude. His first version assumed that every reference points to a page number, and it broke on references of other shapes.

The `citations` array on a Claude Messages API text block accepts five types, so the renderer should branch on `type`. All five have `cited_text`, and the locating fields differ:

- `char_location`: `start_char_index`, `end_char_index`
- `page_location`: `start_page_number` (minimum 1), `end_page_number`
- `content_block_location`: `start_block_index`, `end_block_index`
- `web_search_result_location`: `encrypted_index`, `title`, `url`
- `search_result_location`: `search_result_index`, `source`, `title`, `start_block_index`, `end_block_index`

The first three also carry `document_index` and `document_title`, which Rafael can use to label the footnote. The two search types have `title` instead. Page numbers exist only on `page_location`, and only `web_search_result_location` has a `url` field.